**Q: Is my robots.txt blocking AI bots? What checks that?**

The `ai-crawler-check` skill does. It is part of "AEO Skills: AI Visibility Audit and Reports", a plugin by Atlan in the Claude marketplace, where AEO means answer engine optimization. The skill checks which AI crawlers your site's robots.txt file allows. GPTBot, ClaudeBot and PerplexityBot are the examples that Atlan's listing names. Beyond reporting which crawlers are allowed, `ai-crawler-check` gives you the lines to change in robots.txt. It is meant for cases such as a user asking whether AI can see or crawl their pages.